# Troubleshooting: a setting is missing from the effective organization settings response

**Applies to:** Claude Compliance API, `GET /v1/compliance/organizations/{organization_id}/settings`

### The request returns 404

Either the UUID passed as `organization_id` is unknown, or the organization lies outside the API key's organization hierarchy. Both cases give the same status, so check the UUID and the key.

### A parent-level setting is absent

Five settings describe the whole parent organization: `verified_domains`, `identity_providers`, `organization_creation_blocked`, `connector_domain_guard_enabled` and `centralized_management_enabled`. A key restricted to a single organization does not receive them. Repeat the call with a key that has no such restriction.

### `organization_creation_blocked` or `connector_domain_guard_enabled` is false

These two are true only while the parent organization has a verified domain, so confirm that it has one.

### `compliance_api_logging_enabled` is absent

This setting shows whether compliance logging is on for the requested organization. Plans without the Compliance API do not get it.

### `smart_reports_attribution_enabled` is absent

It can be left out when the API key was created somewhere other than the requested organization. A missing entry does not mean the setting is off.

### Some other setting is absent

The endpoint skips anything the organization's administrators cannot change, for instance a setting governed by Anthropic policy or one the organization does not have available. Settings that report a compliance arrangement with Anthropic are the exception to that omission. They state whether the arrangement is in place for the organization as a whole and take no account of a retention setting on an individual workspace.